Prompt caching gives the highest throughput within Claude API rate limits when it is applied to repeated content. Candidates include system instructions and prompts, large context documents, tool definitions, and conversation history. To tune the caching strategy, monitor the cache hit rate on the Usage page of the Claude Console at platform.claude.com/spending/api-usage.